**Q: My understanding is that a .NET app using the Zoom SDK on Windows ends up as three layers, with a wrapper DLL in the middle. Have I got that right?**

That matches the architecture in the Zoom plugin's "SDK Wrappers and GUI Integration" guide, part of Anthropic's knowledge-work-plugins repository. At the top is the C# application layer, which can be WPF, WinForms or .NET. The middle is a C++/CLI wrapper layer, `zoom_sdk_dotnet_wrap.dll`. At the bottom is the native Zoom SDK, `videosdk.dll` or `sdk.dll`. The guide also labels the two seams: a managed/unmanaged boundary separates the C# application from the wrapper, and a native C++ interface separates the wrapper from the Zoom SDK.